A partner at a small trial boutique spends too many mornings checking court records for new filings. She also wants any drafting help to reflect how her firm thinks about risk and writes its briefs.

The litigation-legal plugin in Anthropic's Claude for Legal repository addresses both points. It includes docket-watcher, a scheduled agent that monitors court dockets for filings and deadlines. It runs on a schedule and has no slash command of its own.

To teach the plugin her practice, she runs `/litigation-legal:cold-start-interview`. A cold-start interview is the setup step around which each Claude for Legal practice-area plugin is built; it learns the team's playbook, alongside a `CLAUDE.md` practice profile that every skill reads from. The litigation version covers risk, landscape and house brief style. Whatever the plugin produces afterwards is a draft for attorney review.